A customs broker who spends his days classifying goods for international shipments wonders whether anyone has built an AI system that ranks well at that work on an outside test, and how many people it took. The description of Federation's session at Code w/ Claude 2026 reports one answer: a 2-person team, building on Claude, hit #1 on Alibaba's global HS classification benchmark in trade compliance. That ranking is the claim of the session description, which doesn't name a Claude model version. In the talk, Federation's CEO and founder shares how the team did it. The session's title, "The 1% problem: How domain expertise + Claude let a 2-person team hit #1 on a global classification benchmark," credits the result to domain expertise combined with Claude.